**After CMEK is live for Claude, what can our cloud team still do with the key?**

*They want a list of operations for the runbook.*

Three controls remain with you under customer-managed encryption keys (CMEK), because the key lives in your own AWS KMS, Google Cloud KMS, or Azure Key Vault while Anthropic uses it to encrypt certain data at rest:

- You can rotate the key.
- You can audit how the key is used.
- You can remove Anthropic's access to it.

The runbook should record the limits too. An attached key can't be removed or replaced, and if the key is deleted, Anthropic can't recover the data it protects.